The deny reason `workspace_id_required` appears in the Claude Console's Workload Identity Federation authentication history when a federation rule is enabled for all workspaces or for more than one and the token exchange named none. The fix depends on the client. With an Anthropic SDK, set `ANTHROPIC_WORKSPACE_ID` to the `wrkspc_...` ID you want. In a raw request, send the `workspace_id` body field. With the `ant` CLI, put `workspace_id` in a federation profile and set `ANTHROPIC_PROFILE` to that profile's name.